**Q: I'm signed in with the `ant` CLI on my laptop. Can my cURL script borrow that login to call the Claude API, and will the same trick do for our CI pipeline?**

On your laptop, yes. `ant auth print-credentials --access-token` prints the access token from your CLI sign-in, and cURL sends it as a bearer token next to the version header:

```bash
curl https://api.anthropic.com/v1/messages \
  -H "content-type: application/json" \
  -H "Authorization: Bearer $(ant auth print-credentials --access-token)" \
  -H "anthropic-version: 2026-10-21" \
  -d '{
    "model": "claude-opus-5-6",
    "max_tokens": 1024,
    "messages": [{"role": "user", "content": "Hello"}]
  }'
```

CI is handled differently. A workload such as a CI job uses a token from Workload Identity Federation rather than a personal sign-in. If you have a Developer API key, you can send that key in place of the token.